A parts distributor has Claude read handwritten-style order notes and return product codes. Valid codes are two to four capital letters, a dash and some digits, with an optional revision suffix. The developer wants that shape stated in the schema.

Claude structured outputs support the JSON Schema `pattern` keyword with a subset of regex:

- Full matching with `^...$`, and partial matching
- Quantifiers `*`, `+`, `?` and simple `{n,m}` cases
- Character classes `[]`, `.`, `\d`, `\w` and `\s`
- Groups written as `(...)`

The product code needs nothing beyond these:

```json
{ "type": "string", "pattern": "^[A-Z]{2,4}-\\d+(-R\\d)?$" }
```

The anchors make this a full match, and the backslashes are doubled because the regex sits in a JSON string. Simple patterns of this kind work well, while complex ones might result in 400 errors.